For work with protein language models, the resource to look for is ESM; for single-cell foundation models, it is TranscriptFormer. Both biological foundation models are external resources that sit alongside biological databases such as UniProt and Ensembl. A researcher using the Claude Desktop App gives Claude access to them by installing the ToolUniverse desktop extension, which serves only as an integration platform.